**Q: Azure-hosted Foundry deployment. Is `web_fetch_20260318` OK?**

No. Microsoft Foundry deployments hosted on Azure support exactly one version of Claude's web fetch tool, the basic `web_fetch_20250910`. The tool itself is available there through the Messages API on all models, so declare it like this:

```python
tools=[{"type": "web_fetch_20250910", "name": "web_fetch"}]
```

Three capabilities of the later versions are unavailable on Azure hosting: dynamic filtering (Claude running code to filter fetched content before it enters the context window), response inclusion, and cache bypass. The restriction comes from where the deployment is hosted, so switching to a newer model does not lift it. With no filtering to reduce token use, `max_content_tokens` on the tool is the way to limit how much fetched content you take in.